**Don't miss a second Compose project**

A single deployment directory for a Claude Enterprise MCP tunnel can have more than one Docker Compose project, and a compromise response has to cover them all. Each other project gets its logs saved under its own file name, using the log command with `-p <name>` inserted ahead of `logs`. Each is also stopped with `docker compose -p <name> down -t 0`, though only once the tunnel is archived. To find out which projects exist, run:

```bash
docker compose ls -a
```